**Choosing how hard the model works**

Aiko runs the technical side of an online tutoring service. One feature rephrases short hints, another checks multi-step proofs, and she is adding a dropdown so that her team can pick how deeply Claude reasons for each. She needs the exact list of allowed values.

The setting she wants on Claude Sonnet 5.5 is `effort`, passed in `output_config` next to adaptive thinking. It controls how hard Claude thinks and accepts five values: `low`, `medium`, `high`, `xhigh` and `max`. When she doesn't choose one, the default is `high`. A request fragment in the Anthropic Python SDK looks like this:

```python
model="claude-sonnet-5-5",
thinking={"type": "adaptive"},
output_config={"effort": "max"},
```

Her team should know one consequence of the lower settings: adaptive thinking on Claude Sonnet 5.5 may skip thinking entirely when the request is easy.